# Source tags in a privilege log review

A privilege log review depends on authorities, and an attorney needs to know where each one came from. The privilege-log-review skill, found in the litigation-legal plugin of Anthropic's claude-for-legal repository, makes research its opening move. In what it calls Step 0, Claude is to look up the forum's privilege-log requirements before reviewing entries: FRCP 26(b)(5)(A) or the state equivalent, together with any local rule variant and the judge's standing orders. From these it identifies which fields are required, how much description is expected, and whether category logs or metadata logs are accommodated, citing primary sources throughout.

Every rule reference and authority in the review output then carries a tag recording its origin.

| Origin of the citation | Tag |
|---|---|
| Legal research connector | `[Westlaw]`, `[CourtListener]`, `[Trellis]`, `[Descrybe]` or the MCP tool name |
| Web search | `[web search — verify]` |
| Recalled from training data | `[model knowledge — verify]` |
| Supplied by the reviewing attorney | `[user provided]` |

Two of these tags include the word `verify`. The skill says such citations carry higher fabrication risk, and it puts them first in line for checking. An attorney reading a review that mixes `[Westlaw]` and `[model knowledge — verify]` citations would therefore start with the latter.

The skill also forbids Claude to strip the tags or collapse them. Its stated reason is that they are the reviewing attorney's signal about which authorities to re-confirm before service.